**`nullable` in a `response_format` schema sent to Claude**

`nullable` is the one keyword outside JSON Schema that the Claude API's OpenAI SDK compatibility layer treats as an exception in a `response_format` schema. The layer accepts it on strings, numbers, booleans, arrays and enums. It returns a 400 error when `nullable` is on an object, next to `anyOf`, `allOf` or `$ref`, or inside `allOf`. Other keywords that are not part of JSON Schema, such as a custom `x-order`, cause a 400 error except on Claude 5.5 and earlier models.